**Which observability backends does the Claude apps gateway support? Protobuf or JSON?**

Any OpenTelemetry-compatible backend works, and both encodings are relayed. The Claude apps gateway receives telemetry from the Claude Code CLI as OpenTelemetry Protocol (OTLP) over HTTP and passes it verbatim to each destination you list under `telemetry.forward_to` in `gateway.yaml`. It handles OTLP encoded as protobuf and OTLP encoded as JSON.

The destination can be a collector you run internally or a vendor's OTLP endpoint, and you can list several at once. Each destination URL must use `https://`, apart from an exception for a collector on the gateway's own loopback interface.